# Worked example: restarting a Google Cloud bucket setup in the Claude Console

An Organization Admin at Acme is setting up customer-owned storage, the Enterprise Frontier Safeguards (beta) feature that keeps a workspace's Sealed Safety Data in the company's own bucket.

**Picking a region.** The **Connect storage** dialog has a **Google Cloud region** list, and any region in it is valid. A colleague asks whether the choice moves Claude's inference. It doesn't: the setting governs where Google Cloud stores the bucket's objects, and it changes neither where model inference runs nor where Anthropic processes data. The admin selects `us-east5`, which Anthropic recommends because its reads and writes to the bucket come from there. A different region could change Acme's network transfer costs.

**Hitting a name conflict.** The Terraform apply fails because the bucket name is already taken. The fix begins with removing the storage destination, which is the Console's record of the bucket. Under **Storage destinations**, a row showing **Needs setup** or **Ready** can be removed with **Delete** in its row menu, so the admin does that. This action never removes a bucket or Anthropic's grants from the project.

**Starting over.** The admin repeats the setup with a new bucket name and a new empty folder. The key and roles created by the first apply are still in the project. Had the test instead reported that another organization used the bucket, the same restart would apply, and the first bucket would also stay where it is.

**Testing.** Ten minutes after the successful apply, the admin clicks **Test setup** and waits for **Ready**. That button sends the same request as the Admin API's activate call for an External Storage, the API's name for the record.